The Safety Cases API lists every Safety Notice in Enterprise Frontier Safeguards (beta), which the bucket files don't guarantee. A Safety Notice is Anthropic's message about your Safety Cases (investigation requests) or your organization, and Anthropic doesn't write each one as a file. Those it does write go to `review-notices/<id>.json` in Amazon S3, named by the notice's `rvn_` ID, and Anthropic never changes them afterward.

```
review-notices/rvn_01Jt5Yw2MnQx8VbK4zRcHd6F.json
```